**Helm, Claude Enterprise MCP tunnel, our own server cert. The cert from the new CA is deployed. How do I make sure nothing still serves the old one?**

Restart the deployment in each cluster:

```bash
kubectl -n mcp-tunnel rollout restart deployment/mcp-tunnel
```

Then wait for two things. The rollout has to end, and this listing of gateway pods has to show no old pod:

```bash
kubectl -n mcp-tunnel get pods -l app.kubernetes.io/component=gateway
```

Both commands assume the name `mcp-tunnel`. This is the "stop serving the old certificate" step in replacing the certificate authority (CA) of a server certificate you supplied. With several clusters, finish it in all of them before you test the tunnel with a tool call, because the test waits until each install serves the new certificate.